Windsor.ai's plugin for Claude can manage Meta Ads (Facebook Ads). According to its listing in the Claude marketplace, it can create campaigns, ad sets and image or video ads, duplicate ad sets, and edit targeting, bids and creative. It can also set budgets, pause or enable, and boost posts. Each change waits for the user's confirmation in Claude, and new campaigns, ad sets and ads are created paused.